**Q: I'm new to Anthropic's Claude for Financial Advisors plugin and want to know what a drift report looks like before I run one. How does it start, and will every heading always be there?**

The drift-analysis template in the portfolio-rebalance-review skill opens with six headings, in this order:

1. Executive Summary
2. Data Note
3. Current Allocation
4. Drift vs. [Reference]
5. Risk & Scenario Analysis
6. Further reads

Not all of them appear every time. The last three are left out when they do not apply to the run: drift when the run was only a risk or scenario question with no reference to drift against, risk when the analytics pass did not run, and Further reads when the advisor accepted none.